Delegation in the AI Fluency framework does not aim to automate everything. Its goal, as Claude Academy's AI Fluency Framework Foundations course puts it, is to create the most effective human-AI partnership for any given task or goal. Delegation here means deciding which work a person does alone, which is done together with AI, and which AI handles independently, with the split chosen for the task at hand.